**How to change a skill in anthropics/financial-services**

These steps follow the CLAUDE.md of the GitHub repository anthropics/financial-services, which holds Claude Cowork plugins and Claude Managed Agent templates.

1. Find the skill in its vertical plugin. Each vertical lives at `plugins/vertical-plugins/<vertical>/` and contains `.claude-plugin/plugin.json`, `commands/`, `skills/` and `.mcp.json`. Skills are edited here, not in the copies bundled with the named agents.

2. Edit the markdown directly. Changes take effect immediately. If the work touches a slash command, test it with the `/plugin:command-name` syntax.

3. Propagate the edit into the agent bundles:

```
python3 scripts/sync-agent-skills.py
```

4. Run the checker before committing:

```
python3 scripts/check.py
```

The checker lints every manifest and confirms that all `system.file`, `skills.path` and `callable_agents.manifest` references resolve. It fails when an `agent-plugins/<slug>/skills/` copy has drifted from its original in `vertical-plugins/`, so a skipped step 3 shows up here for any skill that an agent bundles. It also rejects non-ASCII bytes in a `.ps1` file that has no UTF-8 byte order mark (BOM).

5. Commit. `check.py` self-installs a `pre-commit` hook, using neither Husky nor Node, by way of this setting:

```
git config core.hooksPath .githooks
```

The hook patch-bumps the `version` in a plugin's `.claude-plugin/plugin.json` so that the branch ends up exactly one patch ahead of `main`. The bump happens once, not on every commit. The number matters because a plugin's `version` gates update delivery to users who already have the plugin installed.